"Can't rewind to this message" is the error that **Rewind to here** returns in a Claude Code cloud session running on a self-hosted runner with Claude Code before v2.1.246. On those runners, the action fails for every message except the newest one. To fix it, ask whoever runs your organization's runners to upgrade them.